**Reference card: models and platforms for the tool search tool**

Tool search is the Claude Platform feature through which Claude discovers tools in a large catalog and loads their definitions on demand. Before enabling it, check the model, the platform and the type string.

*Models.* Both variants are available on Claude 4.5 and later models. The supported model IDs, by family:

| Family | Model IDs |
|---|---|
| Fable | `claude-fable-5-2`, `claude-fable-5-1`, `claude-fable-5` |
| Mythos | `claude-mythos-5-2`, `claude-mythos-5-1`, `claude-mythos-5`, `claude-mythos-preview` |
| Opus | `claude-opus-5-6`, `claude-opus-5-5`, `claude-opus-5`, `claude-opus-4-8`, `claude-opus-4-7`, `claude-opus-4-6`, `claude-opus-4-5-20251101` |
| Sonnet | `claude-sonnet-5-6`, `claude-sonnet-5-5`, `claude-sonnet-5`, `claude-sonnet-4-6` |
| Haiku | `claude-haiku-5-5`, `claude-haiku-4-5-20251001` |

*Platforms.* The feature is stable in each of these places:

- Claude API
- Claude Platform on AWS
- Amazon Bedrock
- Amazon Bedrock (bedrock-runtime), through the InvokeModel API only
- Claude Models on Google Cloud (Anthropic managed)
- Claude Models on Google Cloud (Google managed)
- Microsoft Foundry

An application that reaches Claude through the Converse API on bedrock-runtime cannot use tool search there and has to switch to InvokeModel.

*Type strings.* The entry in the `tools` list selects how Claude phrases its searches. With `tool_search_tool_bm25_20251119`, Claude searches using natural language queries. With `tool_search_tool_regex_20251119`, Claude builds regex patterns. Since both variants are available on the same models, choosing one does not narrow the model list, so a team on `claude-haiku-4-5-20251001` has the same two options as a team on `claude-fable-5-2`.